Turning end-user agent interactions into trusted, governed data context, with the data team validating the result, is the job that a Code with Claude session description assigns to Hex's dreaming infrastructure. The session covering this system is listed on claude.com under an address ending in "do-agents-dream-of-data-models", which gives its title as "Do agents dream of data models".